# How to Prepare a Zoom App for Team Chat

These steps follow `build-zoom-team-chat-app`, a reference skill in the partner-built Zoom plugin that is published in Anthropic's knowledge-work-plugins GitHub repository. The skill, invoked as `/build-zoom-team-chat-app`, is background material to consult once the workflow is clear. It covers chatbots, user-scoped messaging, rich cards, buttons, slash commands and chat webhooks.

**1. Confirm your access.** You need a Zoom account, and you must be the account owner, be an admin, or have the "Zoom for developers" role enabled. The path to turn on that role is User Management → Roles → Role Settings → Advanced features → Zoom for developers.

**2. Create the app.** Open the Zoom App Marketplace at marketplace.zoom.us, click Develop → Build App, and select General App (OAuth). The skill warns against Server-to-Server OAuth: S2S apps do not have the Chatbot/Team Chat feature, and General App (OAuth) is the only type that supports chatbots.

**3. Collect the credentials.** Which ones you need depends on the API. The Team Chat API sends messages as a user, and the Chatbot API sends them as a bot.

| Credential | Where it is in your Marketplace app | Needed by |
|---|---|---|
| Client ID | App Credentials → Development | Both APIs |
| Client Secret | App Credentials → Development | Both APIs |
| Account ID | App Credentials → Development | Chatbot API |
| Bot JID | Features → Chatbot → Bot Credentials | Chatbot API |
| Secret Token | Features → Team Chat Subscriptions | Chatbot API |

Of these five values, a Team Chat API project uses two and a Chatbot API project uses all five.